**Q: First week with Claude Fable 5.2. How do I decide when to move effort up or down?**

Begin at `high`, the API default, where most of the capability gain is already present. Claude Fable 5.2, built for demanding reasoning and long-horizon agentic work, supports all five effort levels: `low`, `medium`, `high`, `xhigh` and `max`. Adaptive thinking is always on, so effort is your main control for thinking depth, latency and cost.

Move up to `xhigh` for your hardest long-running coding and agentic work, once you've measured a gain; above `high`, gains are uneven and depend on the task. Move down to `medium` or `low` where your evals show that quality holds. Claude Mythos 5.2 follows the same recommendations.